**Decision Guide: Desktop, Web, or Mobile for Claude Cowork on an Enterprise Plan**

Claude Cowork lets users delegate multi-step knowledge work to Claude. An Enterprise organization has three ways to reach it, and they differ in setup and in where the work runs.

**Choose the Claude Desktop app when the task touches local files, desktop applications, or the browser.** That work requires the desktop app. It is offered for macOS, Windows, and Linux, where support covers Debian and Ubuntu and is in beta. When members use Cowork as a separate option, it runs locally by default on each person's machine, and code execution is sandboxed in a kernel-isolated environment. Its infrastructure requirements therefore differ from those of claude.ai.

**Choose the web or the Claude mobile app when the task needs none of those local resources.** Availability there is subject to organization settings. An Owner has to turn on the setting named "Cowork in the cloud," which starts off. It covers users on a built-in role, and users on a custom role also need the Cowork in the cloud capability. These sessions run in Anthropic's cloud.

**Consider the unified Claude experience when Chat and Cowork should come together.** It reaches web, desktop, and mobile, and it does not depend on Cowork in the cloud. Work that has to run code or use files runs in Anthropic's cloud. Organizations with zero data retention, the HIPAA-ready configuration, or customer-managed encryption keys cannot get the unified experience yet.